`list()`, `retrieve()`, `archive()` and `delete()` are management methods that the Claude PHP SDK offers on `$client->beta->environments` for Claude Managed Agents environments. Only `list()` is called without an argument; the other three receive the environment ID. Deleting is possible only when no session references the environment. Sessions have their own beta removal call, `$client->beta->sessions->delete()`.

```php
$environments = $client->beta->environments->list();
$env = $client->beta->environments->retrieve($environment->id);
$client->beta->environments->archive($environment->id);
$client->beta->environments->delete($environment->id);

$client->beta->sessions->delete($session->id);
```